`claudeCodeProcessWrapperEnabled`, when on, affects the sandbox in Claude Desktop SSH sessions: a session through a host launcher that locates Claude Code itself gets no sandbox settings from the policy, whatever `parentSettingsBehavior` says. Only a Bash sandboxing policy in Claude Code's own policy can require a sandbox for it. `sshHostSandboxUnavailable` set to `refuse` does apply through a launcher that the host's managed settings name in `processWrapper`, where those settings set `"merge"`, no server-managed or gateway settings apply, and the launcher passes its arguments on.